A freight-quote script written by Lena takes the first item of Claude's reply and expects to find the arithmetic request there. It fails because the first item holds prose. A Claude API response's `content` is a list of blocks, and a text block can come ahead of the tool call, as it did in the sample output of the Claude Cookbook calculator recipe (April 3, 2024).

The recipe's Python code therefore selects the block by type:

```python
tool_use = next(block for block in message.content if block.type == "tool_use")
tool_name = tool_use.name
tool_input = tool_use.input
```

A `tool_use` block is Claude's request to run a tool. It has an `id`, a `name` and an `input`. In one sample run the name was `calculator` and the input was `{'expression': '1984135 * 9343116'}`. Lena's fix is to filter on `block.type`.